**When some gateway requests still appear under one AWS principal**

If part of a Claude apps gateway's traffic stays unattributed in AWS, check each Amazon Bedrock (`bedrock`) and Mantle (`mantle`) upstream. Attribution by developer calls for an `assume_role` block containing `session_name` on all of them. One kind of upstream cannot be fixed this way, since assuming a role needs SigV4 source credentials, and the gateway refuses to start when `assume_role` sits beside a bearer token. Requests through upstreams that use `aws_bearer_token` therefore keep a single principal.